`ClaudeAgentOptions(output_format=...)` is how the Python Claude Agent SDK requests structured output, which is validated JSON matching a schema. The value is a dictionary, `{"type": "json_schema", "schema": schema}`, and the options object is passed to `query()` along with the prompt. Messages are consumed with `async for`.

```python
import asyncio
from claude_agent_sdk import query, ClaudeAgentOptions, ResultMessage

schema = {
    "type": "object",
    "properties": {"company_name": {"type": "string"}},
    "required": ["company_name"],
}


async def main():
    try:
        async for message in query(
            prompt="Research Anthropic and provide key company information",
            options=ClaudeAgentOptions(
                output_format={"type": "json_schema", "schema": schema}
            ),
        ):
            if (
                isinstance(message, ResultMessage)
                and not message.is_error
                and message.structured_output
            ):
                print(message.structured_output)
    except Exception as error:
        print(f"Session ended with an error: {error}")


asyncio.run(main())
```